Keeping one list for pre-fetched results and another for tool results makes citation lookups in the Claude Messages API land on the wrong document. The API numbers every `search_result` block in the request with a single running count that starts at 0 and continues through user messages and `tool_result` blocks in order of appearance. Build one flat list in that same order, then index into it with the value that each `search_result_location` citation reports as `search_result_index`.